A startup's head of product was frustrated by how long it took to try out early versions of a feature and compare models, and she wondered whether working closely with a model provider speeds that up. Slack reports that it did. In Anthropic's customer case study on Slack, Samuel Messing, VP of Engineering for search and AI at Slack, said: "Slack's close collaboration with Anthropic has helped our Engineering and Product teams accelerate prototyping and model testing." He added: "By leveraging Claude's advanced AI capabilities, we've been able to create meaningful improvements across the Slack platform." Messing credits the close collaboration for faster prototyping and model testing, names both Engineering and Product teams as benefiting, and credits Claude's capabilities for the platform improvements.